A developer is building a market-scouting assistant for a venture fund. Asked to look into eight startups and summarize them, her agent works through them one after another in a single long loop, and she is sketching a cast of five specialist agents to split the job. Claude Managed Agents (beta, header `managed-agents-2026-04-01`) suggests beginning much smaller. In a multiagent session, a coordinator agent delegates to the agents listed in its roster, and the smallest useful roster holds only the agent itself. She adds a `multiagent` block with the single roster entry `{"type": "self"}`, shown here as a Python SDK argument:

```python
multiagent={"type": "multiagent_20261001",
            "subagents": {"type": "enabled", "predefined_agents": [{"type": "self"}]},
            "workflows": {"type": "enabled"}}
```

That is the recommended first step for work that splits into independent pieces. Cheaper worker agents come afterward, listed next to `self`.